Adding `speed: "fast"` to a request does not speed up a `claude-opus-5-5` deployment on Microsoft Foundry; the deployment answers with an error, although Claude Opus 5.5 supports that speed. On Claude in Microsoft Foundry the deployment determines the speed, and it refuses any `speed` value it does not support. The working approach has two parts: remove `speed` from the request, and send the request to a deployment of the model's `-fast` ID, here `claude-opus-5-5-fast`. That is how fast mode, with up to 2.5x higher output tokens per second, is used on Foundry.